Paying a supplier for delivered goods is the job of `/pay-the-bills` in Anthropic's Small Business plugin, so the reordering workflow moves no money. What that workflow stages is neither a bill nor a payment, and it reaches the ledger only after the owner approves the coding. An unclear code for a new vendor prompts a question to the owner instead of a guess. These limits come from the `ap-processor` skill's approval gate as it applies within the `restock` skill.